While tidying up Claude's setup for #data-platform, Mei removed an AWS entry she didn't recognize. Claude can no longer reach that service, and she finds she can't put the entry back.

Mei is a Claude Tag channel manager, the Enterprise plan role for setting up Claude in specific Slack channels. The entry was a credential that uses Claude's own identity, a group that covers mutual TLS, AWS or GCP service identity, and IAP. A channel manager can't add, change or rotate these credentials. A channel manager can, however, delete one from the channel's bundle, even one an Owner added.

After such a deletion, Claude loses access to that service until an Owner or a Claude Tag admin adds the credential back. Mei's fix is to ask one of them to restore it.